The scale phase is the third stage of Anthropic's Claude Science adoption roadmap. Skills and specialists that worked during the pilot are rolled out to additional groups. Research IT moves from per-lab installs to a managed deployment pattern with four parts: a standard daemon host per group, a vetted network allowlist, a curated skill catalog seeded from the pilot, and a defined set of compute-dispatch targets.